**What shapes can `scope` take on an Admin API key? I'm writing a parser.**

Claude Admin API, version `2026-10-21`. I assumed every key has a workspace ID in there.

**Answer:** Some keys have none, so handle two cases. An organization-scoped key carries only a type:

```json
"scope": {"type": "organization"}
```

No `workspace_id` appears inside it, so a direct lookup of that property fails for those keys. A workspace-scoped key has `scope.workspace_id`, holding the workspace's real ID. The default workspace follows the same rule as any other workspace and reports its actual ID.

```python
scope = key["scope"]
if scope.get("type") == "organization":
    workspace = None
else:
    workspace = scope["workspace_id"]
```

In this parser, `None` means an organization key and never a default-workspace key.